The buyer-list skill in the anthropics/financial-services Investment Banking plugin gives specific advice on financial sponsors, the private-equity and other financial buyers on a sell-side list. It says to check each fund's vintage and deployment pace. The stated reason is that a fund nearing the end of its investment period may be more motivated to buy, a possibility the skill phrases as "may" and not as a certainty.